**A cost meter that climbs too fast**

Omar's tutoring app keeps one long conversation open and adds up the cost reported after each reply. After ten exchanges his meter shows several times what he expected.

He is using the Python Agent SDK in streaming input mode, where `ResultMessage.total_cost_usd` and `ResultMessage.model_usage` are cumulative across turns. Each result already includes the earlier turns, so summing counts them repeatedly. The fix is to read the latest result and overwrite the stored value. The `usage` dict differs: in this mode it is per-turn.

Resumed sessions need the same care. A call that resumes a session also counts the totals restored from that session's earlier calls, so adding yesterday's figure to today's would double-count.

```python
session_cost = {}

def record(msg):  # msg is a ResultMessage
    if msg.total_cost_usd is not None:
        session_cost[msg.session_id] = msg.total_cost_usd  # replace, don't add
```